**When a forward proxy intercepts TLS, which pieces of a Claude Enterprise MCP tunnel am I actually modifying? I count three components.**

Those three components ship in two images. `tunnel-gateway` runs both the setup component and `mcp-proxy`, the stack's own proxy, which is a different thing from your network's forward proxy. `tunnel-client` is the only other image. What decides whether an image changes is inspection: if the forward proxy inspects an image's connections, that image has to trust the forward proxy's certificate authority (CA). To give the setup component that trust, you add the CA to `tunnel-gateway`. To give it to the tunnel client, you add the CA to `tunnel-client`.